For an auction house, a Python developer wants Claude Opus 5.5 to enter lot descriptions into a desktop catalogue. Her prototype asks for instructions in prose and picks out words like "click" with regular expressions, which breaks whenever the phrasing shifts.

The computer use tool (`computer_toolset_20260801`) replaces that parsing with structured `tool_use` blocks. A block's `name` identifies the member action and its `input` holds the arguments. She writes a handler function for each action type Claude might request, then dispatches on the name:

```python
def handle_computer_action(name, tool_input):
    match name:
        case "screenshot":
            return capture_screenshot()
        case "left_click":
            return click(tool_input.get("coordinate"))
        case "type":
            return type_text(tool_input["text"])
    raise ValueError(f"Unknown or unimplemented member: {name}")
```

Here `capture_screenshot`, `click`, and `type_text` are her own functions that act on the display. She calls the dispatcher with `block.name` and `block.input`, and adds cases for other members as needed; all 17 are enabled by default.